The build-connector skill in Anthropic's Small Business plugin lists five priorities for when several ways of connecting a tool would work. They are fewest moving parts, since every component can break unmonitored; nothing to maintain, since the owner cannot debug it and will not pay someone to; failing loudly, since silent failure is worse than no connector; read-only access where possible, for narrower access and smaller consequences; and no per-task cost, unless the owner has agreed to it.